**I removed the last leftover objects yesterday. Why does `media/` still not count as empty?**

*Getting an EFS bucket ready so we can delete its storage destination.*

Old versions and delete markers count as contents, and they outlast the delete. On Claude Platform, Enterprise Frontier Safeguards (EFS, in beta) needs `slab/` and `media/` in the Amazon S3 bucket to be empty before you delete the storage destination, at the top of the bucket and under `safeguards-data/`.

The sequence runs like this. Wait until a few days after the retention period ends for the last data sent there. Delete any objects that still remain, without a version ID. Then let the lifecycle rules clear the old versions and markers, which takes at least 3 days after each delete. One day isn't enough.